# Troubleshooting: data missing from Claude Code's OpenTelemetry export

**No `claude_code.hook` spans in traces (beta).** This span requires detailed beta tracing, a debugging-only mode turned on by `ENABLE_BETA_TRACING_DETAILED=1` together with `BETA_TRACING_ENDPOINT`. Project and local settings ignore both variables, and interactive CLI sessions also need an allowlisted organization. Once active, the span reports `hook_event` (for example `PreToolUse`), `hook_name` (for example `PreToolUse:Write`), `num_hooks` for matching commands executed, and `duration_ms` for their total wall-clock time.

**Hook spans lack the configuration.** `hook_definitions`, the hook configuration as JSON, needs `OTEL_LOG_TOOL_DETAILS`. The outcome counts need no extra variable: `num_success`, `num_blocking` for blocking decisions, `num_non_blocking_error` for failures that didn't block, and `num_cancelled` for hooks cancelled before finishing.

**`new_context` shows on some spans only.** Under detailed tracing its gate depends on the span. `OTEL_LOG_USER_PROMPTS` enables it on `claude_code.interaction` (the user prompt) and `claude_code.llm_request` (new user messages and tool results). `OTEL_LOG_TOOL_CONTENT` enables it on `claude_code.tool` (the call's result). It is always absent for `REPL` and `Poll`, which run Code Mode code and return its output.

**Few `claude_code.system_prompt` events.** This is expected. With detailed tracing and `OTEL_LOG_USER_PROMPTS=1`, the event arrives when a session first sends each distinct system prompt and again after compaction. It holds the complete prompt up to the content limit, 60 KB by default.

**Nothing arrives from a session that uses `otelHeadersHelper`.** This setting names a script that generates export headers. If it fails, or prints anything other than valid JSON of string key-value header pairs such as `{"Authorization": "Bearer your-token"}`, the backend receives nothing until it works again. Follow the `otelHeadersHelper failed` warning.